Conciseness in `SKILL.md` matters even though Claude reads an Agent Skill's main file only when the Skill becomes relevant. Deferred loading postpones the cost without removing it: after the file is loaded, each of its tokens competes for the context window. That window is a public good, shared with the system prompt, the conversation history, the metadata of other Skills and the actual request.